**I'm new to bash. My Claude Code plugin has several settings in its `.local.md` file. Do I need to open the file again for every setting?**

One read is enough. The complete example in `parsing-techniques.md`, in the plugin-settings skill of Anthropic's plugin-dev toolkit, reads the file once, provided it exists. It pulls out the YAML frontmatter, meaning the lines between the `---` markers, and stores that text in a variable. Each field then comes from the cached variable:

```bash
SETTINGS_FILE=".claude/my-plugin.local.md"
FRONTMATTER=$(sed -n '/^---$/,/^---$/{ /^---$/d; p; }' "$SETTINGS_FILE")
ENABLED=$(echo "$FRONTMATTER" | grep '^enabled:' | sed 's/enabled: *//')
```

In the last line, `grep` picks the line starting with `enabled:`, and `sed` removes the field name so that only the value is left. The example reads `mode` and `max_size` from `$FRONTMATTER` as well.